For workplace conversation to become institutional knowledge, people need to work in the open: their discussions, decisions and unfinished work belong in channels that everyone in the company can read and search. That belief has been held from the start by the person who came to Slack in 2017 to pursue this mission through search and machine learning, and who is now the company's Chief Product Officer, Jaime DeLanghe.